**Add Workspace To Service Account** is an endpoint of the Claude API, called as `POST /v1/organizations/service_accounts/{service_account_id}/workspaces`. It adds the service account named in the path to a workspace and gives it the role passed as `workspace_role`. The target workspace is identified by `workspace_id` in the request body. Calls need an OAuth access token with the `org:admin` scope, and Admin API keys are not accepted.